To have the Claude API summarize older turns while thinking in the turns you keep stays valid, a request has to opt in to a beta. This capability, compaction with preserved thinking, runs on select models such as Claude Fable 5.1, and the header it needs is `compact-2026-09-04`. With the Anthropic Python SDK, define the list once and pass it as `betas=BETAS` to `client.beta.messages.create`:

```python
BETAS = ["compact-2026-09-04"]
```